**Q: My understanding is that the Amplitude plugin for Claude is basically just for reading charts. Right?**

No, chart analysis is only one of six areas that the Amplitude plugin's listing in the Claude marketplace names. According to that listing, the plugin also handles instrumenting Amplitude, meaning setting up the analytics themselves, and discovering product opportunities. On the reporting side, it goes beyond analyzing charts to creating dashboards. It further covers managing experiments, and it helps with understanding users and accounts. Put together, the description runs: "instrument Amplitude, discover product opportunities, analyze charts, create dashboards, manage experiments, and understand users and accounts." The plugin is presented as a way to do all of this as an expert analyst would.